On the Claude API and on Claude Platform on AWS alike, running Claude Managed Agents sessions through workers you host yourself is still a beta capability. If you are checking which beta covers a worker that polls a queue, claims sessions and runs their tool calls on your own hosts, the header to look for is `managed-agents-2026-04-01`, the beta header for Managed Agents and its self-hosted sandbox workers.